Custom tools give a Claude Managed Agents (beta) agent access to the result of a Claude API call that has been moved out of a `limited` cloud sandbox. Your application runs the tool and makes the call from there. Keep the tool narrow, and have the application check its input. This replacement fits calls whose result the agent needs while the session is still going.